A brand manager at a cosmetics startup has no law degree, but she is the one who spotted a seller copying the company's logo. She wants to prepare a demand letter and wonders how to bring it to the company's lawyer.

The cease-desist skill in the ip-legal plugin of Anthropic's anthropics/claude-for-legal repository accounts for her role. Users who are not lawyers get a one-page brief for their conversation with an attorney, and they get it before the pre-delivery gate clears. That gate is the checkpoint in send mode that runs before any final draft is written to disk.

The practice profile records whether a user is a lawyer or a non-lawyer under `## Who's using this`. She starts the flow with:

```
/ip-legal:cease-desist --send
```